**Q: If I switch beta headers, will listing the memories in a Managed Agents store return them differently?**

It won't. In Claude Managed Agents, a memory store (beta) holds text documents called memories, each addressed by a path, and this endpoint lists them:

```
GET /v1/memory_stores/{memory_store_id}/memories
```

Its behavior is identical whether the request carries `agent-memory-2026-07-22` or `managed-agents-2026-04-01`. Under both headers the server defines a stable result order, and `path_prefix` and `depth` work the same way.

Send one header only, since putting both on a memory store request yields a `400` error. On Amazon Bedrock, the header to use is `managed-agents-2026-04-01`.